# Troubleshooting: Claude Can't Reach My Blender Scene

The Blender connector lets Claude work with a scene open in Blender. When Claude has no access to the scene, the checks below follow the connector's requirements.

**You are chatting on claude.ai in a browser.** The connector does not work there. Blender has to be running on the same machine as Claude, and for that reason you need Claude Desktop.

**Only half of the setup is done.** Setup has two one-time parts: adding the Blender connector in Claude Desktop and installing an add-on inside Blender. The two sides communicate only when both are in place.

**You dragged the install link only once.** Installing the add-on takes two drags of the same link from the Blender MCP Server page, opened in a browser beside Blender, into the Blender window. The first drag brings up a prompt to add the lab extension repository, and you must allow it. The add-on itself is installed by the second drag.

**It worked last time but not today.** Installation happens once, but the connection is started from inside Blender each time you work. Open your project, choose Edit > Preferences > Add-ons, locate the BlenderMCP tab, and enable it or click 'start MCP server'.

**You want to know whether the add-on is current.** Look at Blender's status bar, which is where Blender posts a notification when updates for the add-on are available.